**Comparison: the two trade-reporting systems behind ICE Data Services for Claude**

The bond trades that a user can query through the ICE Data Services plugin for Claude were reported to one of two systems. The type of bond determines which system applies.

| | FINRA TRACE | MSRB RTRS |
|---|---|---|
| Bond types covered by the plugin | Corporate, agency and securitized products | Municipal bonds |
| Number of product categories named | Three | One |

A question about trading in a corporate bond concerns trades reported to FINRA TRACE. The same holds for an agency product or a securitized product. For these three categories, the plugin's marketplace listing says that queries can reach both real-time trades and historical ones, so a user can ask about current activity or about past activity.

A question about trading in a municipal bond falls on the other side of the table. Those trades are the ones reported to MSRB RTRS, and the plugin lets users query them as well.

The plugin's tools are not named after either reporting system. It provides six of them, and every name starts with the prefix `ids_`:

- `ids_query_trades`
- `ids_get_reference_data`
- `ids_describe_concept`
- `ids_get_schema`
- `ids_classify_trade_size`
- `ids_compute`

Neither TRACE nor RTRS appears in any of the six names. Two of them contain the word "trade": `ids_query_trades` and `ids_classify_trade_size`.